The Vibe AI plugin for Claude retrieves three things from a user's meetings and calls: what was said, what was decided and what was assigned. According to its marketplace listing, it draws on meetings and calls captured in any of three ways, namely with Vibe Bot, with Vibe Dot or with the Vibe AI app.